**CreateZoomVideoSDKObj() and the shared initialization pattern**

`CreateZoomVideoSDKObj()` is the call that opens the initialization sequence in the Zoom Video SDK Windows samples, returning an `IZoomVideoSDK*`. The Zoom plugin's samples reference states that all samples follow the same pattern from there: declare a `ZoomVideoSDKInitParams`, set its `domain` to `L"https://zoom.us"`, set `videoRawDataMemoryMode` to `ZoomVideoSDKRawDataMemoryModeHeap`, and pass the parameters to `initialize`.

```cpp
// Initialize SDK
IZoomVideoSDK* sdk = CreateZoomVideoSDKObj();
ZoomVideoSDKInitParams params;
params.domain = L"https://zoom.us";
params.videoRawDataMemoryMode = ZoomVideoSDKRawDataMemoryModeHeap;
sdk->initialize(params);
```